Working with Zoom Phone outbound calling at the site level draws on four granular OAuth scopes, each ending in `:admin` or `:master`. To get the countries and regions or list exception rules, the scope is `phone:read:site_outbound_calling_rule`. A new exception rule is added under `phone:write:site_outbound_calling_rule` and deleted under `phone:delete:site_outbound_calling_rule`. Updates to a rule or to the countries or regions fall under `phone:update:site_outbound_calling_rule`. The Zoom plugin for Claude (anthropics/knowledge-work-plugins) lists them in `granular-scopes.md`.